**Test plan: server-side fallback on the Claude API**

This plan lists what to verify before releasing an integration that uses server-side fallback, the Claude Platform feature in which a refused request is handed to another attempt through the `fallbacks` request field.

**Request checks**
- The `fallbacks` field follows the rules that the Claude API sets for it.
- For each attempt, the team has written down how its settings resolve, following Anthropic's resolution rules.
- Every other feature that the request uses has been compared with the rules for how `fallbacks` works alongside other features.

**Response checks**
- One test parses a non-streaming response after a fallback, and a second test parses a streaming one. What a response holds after a fallback is defined for both cases, so each path gets its own test.
- A multi-turn test confirms that the next request sends back what the Claude API specifies for the turn after a fallback.

**Fast mode check**
- If the request uses fast mode, the expected speed of the fallback attempt comes from the platform's rules on which speed such an attempt runs at. What to set is specified for each way of falling back, so the test uses the settings for server-side fallback.

**Refusal checks**
- The parser reads the defined fields of a refusal and accounts for when a refusal arrives.
- If the integration also uses batches, threads, compaction or Managed Agents, it has a test for each one it uses, because refusals can show up there as well and Anthropic describes how they appear in each.